**Can't I just put the conformance test in the same pull request as my MCP SEP?**

That isn't where it is required. SEP-2484 (created 2026-03-27) considered requiring conformance tests inside the SEP pull request itself and rejected the idea. A Model Context Protocol SEP and a conformance test go through two independent review processes, each with different maintainers and different CI, and a single pull request would couple them.

Under the adopted design, the conformance scenario is merged into the MCP conformance repository, where its code gets that repository's normal PR review. For a Standards Track SEP that changes observable protocol behavior, the sponsor then confirms that a scenario tagged with the SEP number is merged with a complete traceability file before marking the SEP `Final`.